**Matching a project document's text to its hash (Claude Compliance API)**

The text returned in the `content` field by the Claude Compliance API's `GET /v1/compliance/apps/projects/documents/{document_id}` endpoint has a corresponding hash in the document's metadata. Encoding that text as UTF-8, taking its MD5 and expressing the result in lowercase hex gives the value reported by the sibling `/metadata` endpoint. That value is stored in the `md5` field of the `DocumentMetadataResponse` object.